**`notifications/claude/channel/permission`**

`notifications/claude/channel/permission` is the verdict that a channel, an MCP server relaying tool approval prompts, sends back to Claude Code. It has two fields: `request_id`, echoing the ID Claude Code issued, and `behavior`, set to `'allow'` or `'deny'`. Allow lets the tool call proceed, and deny rejects it. Neither verdict affects future calls. Channels are in research preview. In TypeScript, with `mcp` as the `Server` from `@modelcontextprotocol/sdk` and `request_id` parsed from the user's reply:

```ts
await mcp.notification({
  method: 'notifications/claude/channel/permission',
  params: { request_id, behavior: 'allow' },
})
```